A work installed in ROM is the GPL's example of a case where neither the conveyor nor any third party can still install modified object code on a User Product, and in that case no Installation Information is owed. Otherwise, when object code goes in, with or specifically for use in such a product, and the transaction transfers the right of possession and use in perpetuity or for a fixed term, however it is characterized, the Corresponding Source must come with the information needed to install and execute modified versions. Section 6 of the GNU General Public License v3.0, reproduced for FFmpeg 7.0.2 in anthropics/skills, states this rule.